# How to attach a memory store to a Claude Managed Agents session (Python)

A Managed Agents session begins with a fresh context. A memory store, a beta feature, is a workspace-scoped collection of text documents that lets an agent carry information from one session to the next.

**1. Decide on your stores before you start the session.** Stores go in the `resources` array of the create call. File resources are more flexible, but a memory store can be attached only at creation, and you cannot add one to or remove one from a running session. One session accepts up to 8 stores.

**2. Create the session.** This Python SDK call assumes that `agent`, `environment` and `store` already exist, and that the agent toolset was enabled when the agent was created.

```python
session = client.beta.sessions.create(
    agent=agent.id,
    environment_id=environment.id,
    resources=[
        {
            "type": "memory_store",
            "memory_store_id": store.id,
            "access": "read_write",
            "instructions": "User preferences and project context. Check before starting any task.",
        }
    ],
)
```

If you set beta headers yourself, this is a session endpoint, so it uses `managed-agents-2026-04-01`.

**3. Write the `instructions`.** The field is optional and holds guidance on using the store in this particular session. The agent sees it next to the store's `name` and `description`. Keep it within 4,096 characters.

**4. Choose the `access` mode.** Leaving it out gives `read_write`, and the alternative is `read_only`. Where the store is mounted as a directory in the sandbox, the filesystem enforces your choice. A `read_only` mount refuses writes. A write to a `read_write` mount creates a memory version, an immutable record of the change, attributed to the session that made it.